# Code review: three Bundle Domain request bodies

These bodies were proposed for the beta Create Bundle Domain endpoint of the Claude API, which adds network rules to a Claude Tag Bundle.

**Rule A: "block the whole internet"**

```json
{"action": {"type": "block"}, "match": {"hosts": ["*"]}}
```

Rejected in review. The `*` entry exists for allowing every host. It cannot be used in a block, and it cannot be combined with other hosts.

**Rule B: "allow example.com and its subdomains"**

```json
{"action": {"type": "allow"}, "match": {"hosts": ["*.example.com"], "methods": null}}
```

There are two problems. `*.example.com` covers hosts under the domain but not `example.com`, so the bare hostname needs its own entry. And `"methods": null` does not mean "use the default". Null opens every method, including `POST` and `DELETE`. Leaving the field out gives an allow its default of `GET`, `HEAD` and `OPTIONS`; a block that omits the field covers every method.

**Rule C: "allow only the /docs section"**

```json
{"action": {"type": "allow"}, "match": {"hosts": ["example.com"], "path_patterns": ["/docs"]}}
```

The entries of `path_patterns` are RE2 regular expressions, and each can match anywhere in the path, so `/docs` also fits `/internal/docs`. Anchor it:

```json
{"action": {"type": "allow"}, "match": {"hosts": ["example.com"], "path_patterns": ["^/docs(/|$)"]}}
```

Dropping `path_patterns` would not narrow anything, because its default, null, covers every path.

For later rules, the values `methods` accepts are `GET`, `HEAD`, `POST`, `PUT`, `PATCH`, `DELETE` and `OPTIONS`.